`model_overloaded_error` can appear as a `session.error` in the rail of the road trip planner, the Claude Managed Agents quickstart in anthropics/claude-quickstarts. When the turn then ends with no reply, the API was overloaded and the session ran out of retries. The quickstart's debugging guide offers two fixes: send the message again, or pick another model for the next trip.